SEP-994 (created 2025-07-17) explains its communication framework for the Model Context Protocol (MCP) community as a balance of openness and practicality. Being public by default maximizes transparency and community participation. Going private when necessary protects security and personal matters. Channel separation keeps discussions organized and searchable. Documentation requirements ensure that decisions are preserved and discoverable.